**How to Ask Claude for an Event Page and a Welcome Email in RSVPify**

RSVPify, an event operations platform, has a connector for Claude. Two example prompts in its Claude marketplace listing serve as patterns for wording requests.

**Requesting a branded event page**

1. Name the event with its date and city. The example uses a Q1 leadership summit on March 12 in Chicago.
2. Give the web domain from which branding should be fetched. The example says "brand-fetched from acme.com".
3. Describe the form. The example asks for "a two-question RSVP form."

**Requesting a campaign to new registrants**

1. State the message and the action. The example begins "Draft a welcome email".
2. Set a registration window. The example selects everyone who registered in the last 48 hours.
3. Add a second condition. The example narrows the audience to people traveling from New York.

**Tool names to know**

The connector lists tools whose names begin with `create_`, among them `create_agenda_item`, `create_block`, `create_campaign` and `create_contact`. It also lists cloning tools: `clone_event`, `clone_form`, `clone_campaign`, `clone_seating_chart`, `clone_section` and `clone_block`. Campaigns and blocks therefore have both a create tool and a clone tool. Further tools on the list are `build_agent`, `complete_import` and `counts_by`. Neither example prompt mentions a tool by name; each describes the desired result in plain language.